**We don't use auto mode on our Claude Code self-hosted environment, so a session would have to ask before making a network call from the shell. Can we skip the egress lockdown?**

No, you still need it. The need for default-deny egress, where your network blocks all outbound destinations except an allowed list, holds in every permission mode. `Bash` is already part of the default pre-approved tool set, so a shell command that reaches out to the network runs with no prompt even when auto mode is off.

A permission prompt therefore isn't what stands between a session's shell and an arbitrary host. Restrict outbound traffic for the runner and session containers at your own network boundary. Self-hosted environments are a public beta feature on Team and Enterprise plans.